# One header and one field to unblock rejected requests

Requests to a Claude model with preserved thinking keep failing with "The block is bound to a different conversation", and you want them accepted today. First rule out the exceptions: histories from which you took a secret, personal data or injected text, and requests that turn thinking off, need their thinking removed by hand. Otherwise, accept that spending may go up and that quality and latency may shift, then send a beta header and a `thinking` setting:

```text
anthropic-beta: thinking-binding-controls-2026-08-01
```

```json
{"thinking": {"type": "adaptive", "block_binding": {"prefix_mismatch_behavior": "drop_block"}}}
```